# Case study: one XML report, two model targets on the Claude API

A team generates a daily sales report from two services. Service A calls a Claude model that supports prefilling, the technique of writing the beginning of the `Assistant` turn in the request. Service B calls a Claude 4.6 or later model. Both send the same user turn, a full XML template that opens with `<report>` and marks repeating elements like this:

```text
<region>
    <name>Region Name</name>
    <revenue>$0.00</revenue>
    <growth>0.0%</growth>
</region>
...
```

The `...` says that `<region>` recurs. In Anthropic's example of this report, one such sample yielded three regions in the same structure.

**Service A** adds a prefill taken from the top of the template:

```xml
<report>
    <summary>
        <metric name=
```

In Anthropic's example, Claude's text after this prefill starts with `"total_revenue">$842,567.00</metric>` and runs to the closing `</report>`, leaving out the lines already supplied. Service A therefore joins the prefill and the response to obtain the whole document.

**Service B** cannot share that step. Prefilling the `Assistant` turn is not supported on Claude 4.6 and later models, and the same holds for Claude Mythos Preview. Two substitutes exist for these models. Structured outputs is an option only where the model supports it, and it is the feature for JSON that follows a schema. System prompt instructions are the second option. Because this report is XML, the team chose the system prompt and wrote an instruction of its own:

```text
Reply with the report only, starting at <report> and ending at </report>.
```

Service B keeps the template in the user turn and sends no prefill.